Two of the five core rules in the High-Volume Meeting Platform use case, part of the partner-built Zoom plugin for Claude, concern structure and request handling. The first reads "Keep command and event planes separate": the command side sends meeting-creation requests, and the event side takes in webhooks. The second requires idempotency keys on all meeting-creation requests. An idempotency key identifies a request so that a repeat can be recognized as the same one.